Pretraining comes first in the making of a language model, and it uses a large corpus of unlabeled text. Autoregressive models, including the one underlying Claude, learn at this stage to predict the next word from the text that came before it in a document. A model that has only been pretrained is not inherently good at answering questions or following instructions, and drawing out the wanted behavior often takes deep prompt engineering skill. Fine-tuning and reinforcement learning from human feedback (RLHF) are then used to refine it.